**Running Claude Code cloud sessions on your own image**

An organization that wants its Claude Code cloud sessions to run on an image it builds and keeps up to date itself needs a self-hosted environment. That is the name Claude Code gives to this arrangement, and the image the organization supplies is called the runner image. Access is limited to two plan types, Team and Enterprise, and self-hosted environments currently carry public beta status.